**Q: My understanding is that Rakuten values Claude Managed Agents partly because it doesn't have to build the agent infrastructure itself. Have I got that right?**

You have. Yusuke Kaji, General Manager of AI for Business at Rakuten, said in Anthropic's case study: "As agents become more capable, Managed Agents lets us scale safely without building agentic infrastructure ourselves, so we can focus entirely on democratizing innovation across the company."

He described agents that manage long-running tasks across engineering, product, sales, marketing and finance, and that generate apps, proposal decks and spreadsheets in sandboxed environments. Kaji also described the effect on people: with Managed Agents, Rakuten's power users become "like Galileo," contributing across domains far beyond a single specialty or discipline.